**Q: I told Claude in my prompt to "look it up online" through the Messages API, but no search ran. Isn't search built in?**

Not in the Messages API. A request can use web search only when its `tools` contains a `web_search` tool, so add one there. Three versions exist: `web_search_20250305` for basic search, `web_search_20260209`, which adds dynamic filtering (Claude filters results with code), and `web_search_20260318`, which adds response inclusion control. Some platforms offer only the basic version.

That same tool entry carries the search settings: `max_uses`, domain lists and `user_location`. You may be thinking of Managed Agents, which works differently. There, web search is part of the agent toolset and is on by default once the toolset is added.